The stop procedure for zero data retention (ZDR) is a move of traffic: the platform shifts an end customer's requests for models under its ZDR terms to 30-day retention. Two kinds of event call for it. One is a bad result in `programs.efs.status`, the field shared with Enterprise Frontier Safeguards (EFS), such as `rejected` or `pending` after `active`. The other is Anthropic telling the platform to do so, which matters because not every refusal appears in the status.